**`schema_enforcement_failed` in Resumable Messages**

`schema_enforcement_failed` is a rare case that changes how the last response of a turn is handled in Resumable Messages, the Claude API beta (header `resumption-2026-10-08`) for continuing one assistant turn over several requests. Ordinarily, the `content` of a response that ends the turn is added to the turn's `assistant` message. When `schema_enforcement_failed` is reported, the client discards the response instead. Any tool calls in that response must not be run.